**`CLAUDE_CODE_MCP_SERVER_URL` redaction for restricted helpers**

`CLAUDE_CODE_MCP_SERVER_URL` is an environment variable Claude Code sets to the server's URL when running a Model Context Protocol (MCP) server's `headersHelper`, the command that produces its headers. For helpers whose credential variables Claude Code removes (those supplied by a repository or plugin), any part of the `url` that carries the live value of such a variable, for example `MY_REGISTRY_TOKEN`, arrives replaced with `REDACTED`. A helper in this situation should read its credential from a file or a credential store.